A new private host whose DNS records you control is written twice in the self-hosted Claude Managed Agents settings file during setup of workload authorization grants, the beta feature that gets each agent an OAuth token. One listing names each port in use, since omitting the port would allow them all, and that listing is `mcp.allowed_hostnames`. The other gives just the name, without any port, under `mcp.private_hostnames`.